`error.details.error_code` is the response body field where Delete RBAC Group Claude Code Managed Settings reports its specific error code, for example `rbac_group_managed_settings_not_found`. Those specific codes are not the only possible failures, since the endpoint can also return the general HTTP errors that any method can return. The endpoint belongs to the Claude Code Managed Settings API, which is in beta and available to Claude Enterprise organizations only.